**"Too large," but there was no PDF involved**

In a music-production helper, a user pastes what looks like a page describing a drum sample pack. The link actually serves a ZIP file, and Claude's web fetch tool returns the error code `content_too_large`. The developer had assumed that code concerned only oversized PDFs.

It has a second cause. A fetch can return content that isn't text, HTML or PDF. If the Claude API estimates that such content won't fit in the remaining context window, the `web_fetch_tool_result` can be a `content_too_large` error. The app's error message should therefore not assume a PDF, and it can ask for the pack's description page.

This context window check doesn't apply to fetches from dynamic filtering, where Claude runs code on fetched content before loading it. Dynamic filtering needs `web_fetch_20260209` or later, with Claude 4.6 and later models or Claude Mythos Preview.